An airline catering company issues all of its internal certificates from one central system, with its own renewal calendar. The developer linking Claude to the meal-planning service wants the new connection handled there too, with the signing key never leaving that system.

MCP tunnels in Claude Enterprise provide the "your own server certificate" option for this. He creates the certificate authority (CA), and an Owner or Primary Owner adds it in claude.ai. The CA key stays in his own certificate system, unlike the other two options, where it is in the deployment.

In exchange, he takes over the server certificate for the proxy in the tunnel stack, the deployed tunnel software. He issues it, checks it and renews it, because the stack's setup component doesn't do so under this option. The renewal goes on his calendar, along with the deadline for replacing the CA.